"Building Products on Claude Opus 4.7 — A Customer Success Story with Solve Intelligence and Blitzy" is an on-demand webinar from Anthropic. It brings founders and product leaders from the two companies together with a member of Anthropic's Applied AI team. The featured speakers are Marius Buleandra of the Applied AI team at Anthropic, who is also a former YC founder; Sanj Ahilan, co-founder and Chief Research Officer at Solve Intelligence; and Sid Pardeshi, co-founder and CTO at Blitzy.